**Three malformed values that Claude Tag rejects**

Each of these values, sent to a Slack channel or workspace to set how Claude participates, gets a `400`:

```
"mention_only"
{}
{"type": "mentions"}
```

The first is a string, the second is an object lacking `type`, and the third uses a `type` that the API doesn't recognize. What the beta Claude Tag API for Claude Enterprise organizations expects in `reply_mode` is an object with a known `type`, such as `{"type": "mention_only"}`.